Appended delta messages are how a Claude API application reports changing context under preserved thinking, the check on models such as Claude Fable 5.2 that ties `thinking` blocks to the conversation before them. Date and time, the user or account line, working directory, environment, instruction files only the developer controls, feature flags, and model and client version all stay out of `system` and the opening message. They are announced once, in the first user turn or in a `role: "system"` message appended after it. Afterwards a new message states only what changed:

```json
{"role": "system", "content": "Primary working directory: /repo/worktrees/x (was /repo)"}
```